Mei runs observability at a delivery company. She wants Claude Desktop data flowing into her team's collector, control over app updates, and a clear view of whether the app reports to Anthropic.

One page of the Enterprise Admin Console, the Anthropic-hosted console for Claude Desktop 3P configuration, covers these. At claude.ai, she opens **Organization settings > Desktop 3P > Telemetry & updates**. It controls telemetry to Anthropic, which is on by default, as well as usage analytics, OpenTelemetry export, update policy, the relaunch window and re-check interval, and audit log export.

Usage analytics reports go to `api.anthropic.com`. If her OpenTelemetry collector needs a secret header, Mei doesn't type it into the console. She installs a helper script on every device, in a folder only administrators can change, and enters its full path in **OTLP headers helper script**.